A version, a list of betas and a workspace ID can each travel as a header on a request that deletes a Managed Agents session through the Claude API's beta route `DELETE /v1/sessions/{session_id}`. The version is a string in `anthropic-version`. The betas form an array of `AnthropicBeta` values in `anthropic-beta`. The workspace ID is a string in `anthropic-workspace-id`. All three are listed as optional headers of the Delete Session endpoint.